**Must I pick apart every streaming event by hand to pull out Claude's text, or does the Ruby library help with that?**

The library helps. In the Anthropic Ruby SDK, the object returned by `anthropic.messages.stream(...)` has a `text` helper that yields only the generated text, so there is no event filtering to write. Call `stream.text.each` and use `print` rather than `puts`, so that the pieces join up without added line breaks. The same stream object exposes other helpers too, including accumulation and SDK-specific events.

```ruby
anthropic = Anthropic::Client.new
stream = anthropic.messages.stream(
  max_tokens: 1024,
  messages: [{role: :user, content: "Write a haiku about rain."}],
  model: Anthropic::Model::CLAUDE_OPUS_5_6
)

stream.text.each { |text| print(text) }
```